# Scenario: cross-checking 200 product claims in one Claude Managed Agents session

A publisher has a buying guide with 200 factual claims and wants each one verified against manufacturer pages. The job has many independent pieces, which makes it a candidate for multiagent orchestration in Claude Managed Agents (beta, header `managed-agents-2026-04-01`). Orchestration lets one agent coordinate others inside a single session. The agents can work in parallel, each in an isolated context, which helps output quality and can shorten the time to completion.

**Choosing the mechanism.** Dynamic workflows fit most work that needs more than one agent, whether it has many pieces, runs in parallel, or is a long task that should finish sooner. Cross-checking is a typical case, as are audits, migrations and deep research.

**What happens.** The session's agent writes a workflow, a program that runs many agents in phases and merges what they produce. It might check claims in one phase and reconcile disagreements in the next. The workflow defines its own agents or selects them from a list the developer supplies. The server executes the program in the background as one workflow run.

**During the run.** Results travel from agent to agent programmatically, without Claude's direct involvement, so the main thread can answer an editor who asks how far the work has come. The developer tracks the run phase by phase and can read any of its threads. The agent cannot message those threads with follow-up questions, and the server archives each one by the end of the run.

**Cost.** Each agent in the run consumes tokens. A session budget caps the session's spend, runs included, and its amount is in cents: "500" means $5.

The `multiagent_20261001` type, which offers workflows alongside subagents and an advisor, is not available on Amazon Bedrock, where only `coordinator` is accepted.